Which API should an agent call if Claude is to keep a feature checklist and resume from it in the next session? That persistence comes from the memory tool, Claude's client-side tool for files that survive between conversations. Exactly one API is listed as supporting it, marked Available for all Claude models. That API is the Messages API, whose endpoint is `/v1/messages`.